**Is there any way to get industry research like IBISWorld inside Claude, or do I have to keep copying reports over by hand?**

There is a plugin for it. IBISWorld has a listing in the Claude marketplace on claude.com, the catalog where Anthropic's partners present products that connect to Claude. The listing describes IBISWorld's offering in one line as "Financials, risk data and analysis on 50,000 industries" and includes an "Add to Claude" button for adding the plugin. So the three kinds of material it advertises are financial figures, data about risk, and analysis, and the coverage it names is 50,000 industries.